The Claude Code Base Action, which runs Claude Code within GitHub Actions workflows, accepts two kinds of static credential. `anthropic_api_key` takes an Anthropic API key for direct Anthropic API authentication. `claude_code_oauth_token` takes a Claude Code OAuth token and serves as an alternative to the key. An API key is passed from a GitHub secret like this:

```yaml
anthropic_api_key: ${{ secrets.ANTHROPIC_API_KEY }}
```